**Q: If a user interrupts the agent during an MCP Task, does my MCP server hear about it?**

Yes. In Claude Managed Agents (beta) with async tools, when Anthropic's server ends the script that made the call, such as at an interrupt, it sends the MCP server a request to cancel the MCP Task. It does the same when the task asks for input, because a session can't give any. In both cases the call is closed with an error result. A cancel request isn't proof of cancellation, though: the work might still complete on the MCP server. Other endings, such as the call reaching its time limit, send no cancel request.